**Looking at my agent's transcript, there's a Bash call running `cat` on a `SKILL.md` file that I never asked for. Bug?**

No, that call is how Agent Skills are activated. A short snippet from each available Skill is appended to the agent's system prompt. When a request matches one of them, Claude (on a supported model such as `claude-opus-5-6`) "triggers" that Skill by reading its `SKILL.md` instruction file through a Bash tool call. For the `pdf` Skill, the command is:

```bash
cat /mnt/skills/pdf/SKILL.md
```

The file's contents come back as the tool result, and that result is what places the full instructions in the context window. Before the call, the snippet in the system prompt was the only part of that Skill in context.